Priya runs a document-management product whose remote MCP server already works as a connector in Claude. Her users ask Claude to save a PDF into one of their folders, and until now she has told them to download the file and drag it into her web app by hand.

The fit is a file upload, through the experimental MCP extension File Uploads and Downloads (`io.modelcontextprotocol/files`), which may see breaking changes. An upload lets a tool receive the user's file from Claude. To receive uploads, Priya should build on the low-level `Server` class of the TypeScript or Python MCP SDK, since the library must let a tool return an `input_required` result with its own `_meta`. Her server must also serve MCP revision 2026-07-28, and users must add the connector from the Connectors Directory.

```ts
import { Server } from "@modelcontextprotocol/server";
```

```python
from mcp.server.lowlevel import Server
```